Two colleagues at an architecture firm compare screens. When Hana ran out of her allowance, Claude stopped her and told her when to come back. When Marcus ran out of his, the message was different: "5-hour limit resets [time] - continuing with usage credits." Hana asks why he got to keep going.

The difference is usage credits. Paid Claude users who have usage credits enabled in Usage settings see this slightly different usage limit message when they reach their five-hour limit: it gives the reset time and says they are continuing with usage credits. It appears only for members with access to usage credits, so not everyone on a paid plan will see it. The standard blocking message, which Hana saw, is "5-hour limit reached - resets [time]." To see Marcus's version, she would need access to usage credits and have them enabled in Usage settings.